**Three NetSuite tools for Claude that end in _app**

Three tools on the Claude marketplace page at claude.com/marketplace/plugins/oracle-netsuite have names ending in `_app`. One is named for a selector, one for report filters and one for a prompt library:

```
ns_selector_app
ns_report_filters_app
ns_prompt_library_app
```

That page is the NetSuite listing, which links Claude to NetSuite so that AI can query and analyze its data.